Explicit cache breakpoints are prompt caching markers placed at chosen points in a Claude API request, as opposed to the ones that automatic caching places. When Claude Code's Claude API skill added caching to the code behind Anthropic's caching measurements, it set three of them. The system block received one, and each of the two most recent user turns received one. That layout describes what the skill did on that particular codebase.